**How do I stop one of my Claude projects from messaging my other projects?**

Open that project's settings and turn off messaging there. The control is per project: according to Anthropic's Claude changelog entry of December 22, 2026, you can turn off messaging for a project in its settings. Messaging between projects is the feature that lets one project message your other projects when you run more than one. It is in beta for individual accounts on Pro, Max, and Ultra plans in the Claude apps, and Anthropic says it may change during the beta.